Weeks after completing a research interview on Claude Pro in October 2026, a librarian hoped to learn what came of the study. She had set herself a monthly reminder to search for results, unsure whether Anthropic would ever get in touch.

Her interview was an Anthropic Interviewer session. Anthropic Interviewer is the research survey tool on consumer products such as Claude Free, Pro and Max. For sessions completed on or after September 29, 2026, Anthropic may contact participants for two reasons. One is to reach them about their transcript. The other is to share published findings or insights from research interviews they participated in. The librarian may hear from Anthropic on either topic, although such contact is something Anthropic may do and is not guaranteed.